MultiVI, the deep generative model for multiome data (RNA-seq and ATAC-seq from the same cells), has four capabilities listed in the scvi-tools skill of Anthropic's bio-research plugin. It learns a joint latent representation across the RNA and ATAC modalities. It handles missing modalities, meaning cells with only RNA or only ATAC measurements. It enables batch correction across experiments. It also supports imputation of a modality that a cell lacks.